For the second time this year, a print-on-demand shop had to refresh a certificate by hand on the stack that connects Claude to its product catalog. The developer wants to know why the automatic job isn't doing it.

A Claude Enterprise MCP tunnel renews a server certificate issued by the setup component through a daily renewal. After an expiry, the last step is to correct what stopped that renewal or the manual run. Where to look depends on the install:

- **Helm:** Read the logs of the failed Jobs of the renewal CronJob, `mcp-tunnel-cert-renew`, and check the `cert-renew` rule in the egress policy.
- **Docker Compose:** Check the renewal schedule.

The shop runs on Helm, so the failed Jobs and the egress rule are its two places to check. A research preview tunnel must be on release 3.0.0 or later for this advice.